**I've uploaded a few skills to Claude in Office. How do I keep them safe if a Windows update resets the add-in?**

A Microsoft 365 update on Windows can open Claude for M365 on empty storage, so save the skills you rely on to your Claude account. Open the **Skills** menu, hover over a skill you uploaded, and click the cloud icon, **Save to claude.ai**.

That icon shows up only when the add-in connects to claude.ai with a Claude account. You won't find it in Claude for Government or in third-party platform deployments, including those managed from the Enterprise Admin Console. In those deployments, keep the original file of every skill you upload, and for a skill that was drafted or edited, copy its text from **Edit skill**.